Expecting a finished letter, a criminal defense clinic student asks Claude for an appointment confirmation and instead receives an outline, a checklist and a request to write it himself. His clinic uses the `client-letter` skill from the legal-clinic plugin in Anthropic's anthropics/claude-for-legal repository, and it is running in `guide`, the default pedagogy posture (the setting that decides how much Claude writes versus the student). In `guide`, the skill tells Claude to produce the structure and a checklist covering required elements, plain-language targets and the sign-off per the student practice rule. Claude asks the student to draft each section, then gives feedback on register, reading level, required elements and what he missed. Claude offers to fill in a section only when the student has tried it once, so his way forward is to write a first attempt.